**Who watches the expiry date of an MCP tunnel certificate?**

The team running the cluster does, however the tunnel was installed. Anthropic's Helm chart for MCP tunnels, a Claude Platform research preview, supplies renewal automation but leaves expiry monitoring and the check that a renewal finished to you. How much else is manual depends on provisioning. An install that authenticates through Workload Identity Federation (programmatic access) gets a renewal CronJob. An install whose credentials you supplied yourself has none, and you must sign the replacement certificate. That second mode is the one configured with `setup.enabled: false`.